**A steady offset between the pointer and the button**

Misses that all lean toward the same side point to a size mismatch rather than a misread screen. An application using the Claude API computer use tool returns screenshots at one size, Claude answers with coordinates measured on those images, and the application then clicks on a display of another size with no conversion. The remedy is coordinate scaling: adjust x and y by the ratio of screen size to screenshot size before the click is issued. A Mac with a Retina display needs extra care, because its 2x device pixel ratio makes captures twice the resolution of the logical screen coordinates.